**Q: How should I test a behavior change in hand-written anthropic-sdk-rust code, and where does the test go?**

Under the repository's CLAUDE.md, a behavior change comes with a test that fails before the change and passes after it. If the change involves a guard, test both sides of it, and check that the setup really reaches the path in the test's name.

Exercise the behavior through the public API with HTTP mocked. For code that shapes a request, assert on the wire request: method, path, headers and body.

Put the test in a hand-written file. The generated tests for API methods only check shapes against the mock server, so they aren't the place for a behavior test of hand-written code.